Jonas, a game developer, copied a teammate's model setting into Claude Code on Amazon Bedrock. His first prompt failed, and he began rechecking his AWS keys. The message on screen was:

```text
API Error (us.anthropic.claude-sonnet-4-6): 400 The provided model identifier is invalid. Try /model to switch to us.anthropic.claude-sonnet-4-5-20250929-v1:0.
```

The message points at the model ID. `The provided model identifier is invalid` means Amazon Bedrock doesn't recognize that ID in his region. The parentheses show which ID was rejected, here `us.anthropic.claude-sonnet-4-6`, and the end of this message suggests using the `/model` command to switch to another ID.

To choose a replacement, Jonas lists the IDs his region offers with `aws bedrock list-inference-profiles --region your-region`, which needs the `bedrock:ListInferenceProfiles` permission. He then swaps the invalid ID for one from that list.